Suppose your shell exports `ANTHROPIC_BASE_URL` to route Claude API traffic through a gateway, and your `ant` profile has no saved `base_url`. Logging out with `ant` 2.9.0 or later would deliver your tokens to that gateway, since these versions revoke tokens as well as delete them and fall back to the variable when the profile has no `base_url` of its own. To keep the gateway or proxy from receiving them, remove the variable for the duration of the call by running `env -u ANTHROPIC_BASE_URL ant auth logout`.